Claude Fable models have two rate limit rows on the Claude API: one for Claude Fable 5.2, and one shared by Claude Fable 5.1 and Fable 5. Both rows carry these per-minute values:

| Usage tier | Requests (RPM) | Input tokens (ITPM) | Output tokens (OTPM) |
| --- | --- | --- | --- |
| Start | 4,000 | 500,000 | 100,000 |
| Build | 10,000 | 1,500,000 | 300,000 |
| Scale | 13,000 | 4,000,000 | 800,000 |

Claude Mythos 5.2, Mythos 5.1, and Mythos 5 are not covered and share their own set of limits.